The `/new-sdk-app` command of the Agent SDK Development Plugin (`agent-sdk-dev`, in anthropics/claude-plugins-official) does not stop at a working Claude Agent SDK project. Once setup is complete and verified, it tells Claude to show the user four common next steps: how to customize the system prompt, how to add custom tools via MCP, how to configure permissions and how to create subagents. These form one part of the getting-started guide that Claude provides.